# Worked Example: Taking Back Approval on a Scheduled Task

Priya has a Claude scheduled task that uses the Google Calendar connector, and she wants to approve every calendar change herself.

**Starting point.** With the connector connected, Claude reads her calendar without asking, which is the default. For changes such as adding or deleting an event, she has three settings to check before asking: Permission mode, the connector's Tool permissions, and the scheduled task's approval mode. The third matters here because every scheduled task carries an approval mode of its own.

**The choice that removed the prompt.** During one run, Claude asked to add an event, and Priya selected **Allow for all scheduled runs**. That selection lets later runs use the same tool without asking.

**The repair.**

1. She opens the scheduled task.
2. She sets it to **Manual**.
3. She removes any approval listed under **Always allowed**.

Both the mode and the saved approval need attention, so she doesn't stop at step 2.

**The next request.** When Claude asks to make another change, Priya reads the request and selects **Allow once**. This approves that single change, and Claude asks again the next time.

**One more instruction.** Some of her events have guests, and Google Calendar can email them whenever Claude adds, changes, or deletes an event. To prevent the emails, Priya tells Claude not to notify the guests.